**The `MessageBatch` object: `type` and `id`**

`MessageBatch` is the object returned when you create a batch with `POST /v1/messages/batches` in the Claude Message Batches API. Its `type` field names the object type and is always `"message_batch"`. Its `id` field is a string that uniquely identifies the batch. The format and length of IDs may change over time, so code should not depend on either. An excerpt of a response looks like this:

```json
{
  "id": "msgbatch_013Zva2CMHLNnXjNJJKqJ2EF",
  "type": "message_batch"
}
```